**`agent.mcp_elicitation` event (Managed Agents on Amazon Bedrock, beta)**

`agent.mcp_elicitation` means an MCP server cannot finish a tool call until a person acts, for example by signing in or giving consent at a link. MCP calls such a request an elicitation. The person is the `person_actor` in the session's `created_by`: the one who signed in through an identity provider and created the session. The service sends the event only when a person created the session and its agent names a gateway that takes the person's token. Elsewhere, such as when `created_by` is a `role_actor`, the tool call ends with an error result.